**Testing a Claude Platform OAuth callback on changing local ports**

A development server that listens on a different port from run to run doesn't need a separate registration for each port. Registering a local-development address with an asterisk in the port position, as in `http://localhost:*/callback`, covers any port. That form is the only flexible match that the Claude Platform OAuth beta offers. In all other cases there is no wildcard or prefix matching, and the `redirect_uri` in the request must exactly equal one of the app's registered URIs, of which it can have 10 at most.